**Decision guide: does Get Chat Project Usage fit the question?**

Get Chat Project Usage is a Claude API endpoint listed on the Chat page of the organization analytics reference. Four checks show whether it matches what a developer is trying to retrieve.

**Is the question about individual projects?** The endpoint returns activity broken down by project, so it fits when the answer needs to show activity for each chat project.

**Is the period a particular day?** The activity that comes back is for a given day. A question of the form "what activity did each project have on this day?" matches that scope directly.

**Can the client follow pages of results?** Pagination on this endpoint is cursor-based. A cursor is a marker of position within a list of results that is delivered in pages, and a client that wants the full list for the day uses it to move from one page to the next.

**Is the request addressed correctly?** The HTTP method is GET, and the path ends in `chat/projects`:

```
GET /v1/organizations/analytics/apps/chat/projects
```

When the need is per-project activity for one given day, read through cursor-based pages, Get Chat Project Usage is the matching Claude API call.